**Scheduled deployments and workflow runs: two message-free triggers**

Scheduled deployments and workflow runs can both put an unpaused agent to work on a self-hosted Claude Managed Agents server without anyone writing to it. The deployments go back to starting sessions. A run that ends after the unpause, at its time limit for instance, can lead the agent to begin a turn. Deal with both before unpausing: pause or archive the deployments you don't want, then end every session's runs and wait for them to drop off the list of open runs.